**Can Claude use an MCP server that only lives on our internal network?**

*Our MCP servers sit behind the corporate firewall, and nobody here is going to put them on the public internet. Does that rule out using them with Claude?*

It doesn't. MCP Tunnels exists for this case: it securely connects Claude to MCP (Model Context Protocol) servers running in your private network. You don't open inbound ports, and you don't expose those services to the internet. When Claude needs one of the servers, its request travels through a secure tunnel and is encrypted in transit.

Two things to know before you plan around it. MCP Tunnels is in private beta, and it relies on Cloudflare's Tunnel service, so Cloudflare is part of the connection path.